**Q: I'm writing a thin client for sessions in the Claude API beta. I assume updating a session is a `PATCH`, like most REST APIs I've used?**

No, a session is updated with `POST`, sent to the session's own path. The Claude API beta has six Sessions endpoints, where `{session_id}` stands for the ID of one session:

```http
POST   /v1/sessions                        # Create Session
GET    /v1/sessions                        # List Sessions
GET    /v1/sessions/{session_id}           # Get Session
POST   /v1/sessions/{session_id}           # Update Session
DELETE /v1/sessions/{session_id}           # Delete Session
POST   /v1/sessions/{session_id}/archive   # Archive Session
```

Three of these use `POST`, so the path tells them apart: the bare collection creates, the path with an ID updates, and the `/archive` suffix archives. Deleting a session is a separate operation from archiving it and uses the `DELETE` method.